**Secrets and repeat requests at the end of an MCP upload**

Upload URLs and the `requestState` string should not appear in the results or errors that an MCP connector returns as it finishes a file upload from Claude. Asking for the file again at that point is also ruled out, since an upload request is not a valid answer to the second tool call. Both rules govern servers that implement the experimental MCP extension `io.modelcontextprotocol/files`, in which breaking changes are expected.